After a merger, a garden-design software company ended up with one backend on Microsoft Foundry and another on Google Cloud, plus a prototype that calls the Claude API directly. None of it touches AWS. The lead engineer wants all three to continue long planting proposals after a pause, using a single approach.

Resumable Messages covers them. Outside AWS, this feature for resuming a paused turn is offered in beta on four platforms: the Claude API, Microsoft Foundry, Claude Models on Google Cloud (Anthropic managed), and Claude Models on Google Cloud (Google managed). The beta header is `resumption-2026-10-08`.

The engineer should note which Google Cloud variant the second backend uses. On the Google managed one, the order of a request's JSON fields or a change to `max_tokens` can cause another prompt cache write. Rates for a cloud platform are found in cloud platform pricing.